**The `aws-external-anthropic` service name**

`aws-external-anthropic` is the service name for which SigV4 requests to Claude Platform on AWS are signed. The platform, which serves the first-party Anthropic API on AWS infrastructure, runs in a separate AWS account from Amazon Bedrock. Consequently, an IAM role scoped to Bedrock doesn't authorize it. This matters when a Claude apps gateway's `anthropicAws` upstream authenticates with SigV4 rather than an API key.